**Recipe: granting a Managed Agents agent only the network reach that its job needs (Rust)**

Managed Agents (beta) has network-related settings in two places. The environment, where sessions run, can use limited networking with a list of hosts. The agent's toolset has separate switches for web fetch and web search. This recipe for the Anthropic Rust SDK suits a job that calls one known service and does no web research.

**Step 1: name the hosts.** Pass every host that the agent needs to `.allowed_hosts([...])`. The type is in `anthropic::types::beta::environments`, and the host below is a placeholder.

```rust
let network = BetaLimitedNetworkParams::new().allowed_hosts(["builds.example.com"]);
```

Supply `network` to `BetaCloudConfigParams::new().networking(network)` when you configure the environment.

**Step 2: switch off the web tools.** Each web tool has a config type of its own. Start from a toolset-wide default, then add one entry per tool with `.add_config(...)`. These types are in `anthropic::types::beta::agents`.

```rust
let toolset = BetaManagedAgentsAgentToolset20260401Params::new()
    .default_config(
        BetaManagedAgentsAgentToolsetDefaultConfigParams::new()
            .permission_policy(BetaManagedAgentsPermissionPolicy::auto()),
    )
    .add_config(BetaManagedAgentsWebFetchToolConfigParams::new().enabled(false))
    .add_config(BetaManagedAgentsWebSearchToolConfigParams::new().enabled(false));
```

**Step 3: attach the toolset.**

```rust
let params = AgentCreateParams::builder()
    .name("Coding Assistant")
    .model("claude-opus-5-6")
    .build()
    .add_tool(toolset);
```

**Notes.** Turn a web tool on only when a task depends on the web. Because the default above uses the `auto` permission policy, a tool call may pause for approval, and your loop over the session's event stream has to answer it.